The event loop in a photo-archive migration tool only prints what the Claude agent says. Its Rust author then gave the agent's tools the permission setting below and wonders whether printing is still enough.

```rust
BetaManagedAgentsAgentToolsetDefaultConfigParams::new()
    .permission_policy(BetaManagedAgentsPermissionPolicy::auto())
```

It isn't. Under the `auto` permission policy of Claude Managed Agents (beta), a tool call can pause and wait for approval. The application's loop over the session's event stream is where that pause gets answered, so the loop has to handle paused calls as well as display output.

The decision itself comes from a function the developer writes, for example `approve`, which takes the tool's name and its input as a `serde_json::Value`. It can ask a person or apply the application's own rule. When nobody is watching the run, it should deny the call, and it should never allow every paused call.